The account team exclusion is an alternative to creating a new project on Claude Models on Google Cloud (Google managed). Before your company accepts the Platform Zero Data Retention terms, you can ask your Anthropic account team to keep zero data retention (ZDR) off a project that's already linked and that carries requests which shouldn't get ZDR. The entire project must then meet the 30-day data retention requirement of the models it uses. Accept the terms only after the account team confirms.